Comments that a business's account has not yet answered can sit on Instagram, TikTok, YouTube, a Facebook Page or a LinkedIn Page, and unanswered replies can sit on Threads. The Claude plugin Windsor.ai for Local Business collects them together with drafted replies, and anything posted or hidden waits for the user's approval. That work is done by the `/comment-inbox` command.